A paralegal at a logistics firm sees an extra paragraph beneath a draft letter to a carrier and asks whether the carrier is supposed to read it too.

The carrier is not. That paragraph is the "send gate" note added by the `/demand-draft` skill in Anthropic's litigation-legal plugin, part of the claude-for-legal GitHub repository. The skill appends it to the in-chat draft and to any internal preview, set apart from the body. It is addressed to the reviewer, is not letter text, and is stripped before the letter goes out.

The note opens, "This is a draft demand letter for attorney review, not a letter ready to send." It also states, "A licensed attorney reviews, edits, and takes professional responsibility before sending. Do not send this draft unreviewed." The paralegal's next step is to route the draft to a licensed attorney.